**Q: Could someone show me a quick shell command to see the versions of a Claude plugin? I'd like to try it before writing any code.**

Set `PLUGIN_ID` to the Plugin's ID, which starts with `plugin_`, put your key in `ANTHROPIC_API_KEY`, and call the List Plugin Versions endpoint of the Claude Plugins API:

```bash
curl https://api.anthropic.com/v1/organizations/plugins/$PLUGIN_ID/versions \
    -H 'anthropic-version: 2026-10-21' \
    -H "Authorization: Bearer $ANTHROPIC_API_KEY"
```

The key must be an Admin API key with `read:plugins` or `read:org_audit`, or a Compliance Access Key with `read:compliance_org_data`, a scope accepted only while the Compliance API is enabled. Versions come back newest first. The Plugins API serves Claude Enterprise organizations only, excluding those with HIPAA readiness enabled.